**Q: How will I spot the teaching bits from the Explanatory Output Style plugin in Claude's replies? What do they look like?**

They appear in a distinctive insight box. With the Explanatory Output Style plugin from the Claude marketplace enabled, each box opens with a "★ Insight" header and a horizontal line, holds 2-3 key educational points about the code, and ends with a second horizontal line. The plugin's example output format is:

```
★ Insight ─────────────────────────────────────
[2-3 key educational points about the code]
─────────────────────────────────────────────────
```

The bracketed line is a placeholder for the actual points, which address implementation choices, pattern conventions and design trade-offs in your codebase.